**I've always filled PDF forms with scripts. Why would I bother with the PDF Viewer plugin's fill-form command?**

Anthropic's `/pdf-viewer:fill-form` command, in the knowledge-work-plugins repository, gives three reasons for choosing it over programmatic form filling. The first is visual confirmation: you watch each value land in the right box instead of trusting a success message. The second concerns unnamed or unlabeled fields, which Claude can identify by looking at a screenshot of the rendered page and seeing which printed label sits beside each one. The third is easy correction, since you can edit or clear a field in the viewer yourself or ask Claude to fill it again with new values.